**Dependencies for Claude login in Python?**

*What do I install to talk to `auth.claude.com`?*

You need an HTTP client and a helper for the code challenge. No SDK covers `auth.claude.com`, so Sign in with Claude (beta) code calls it directly over HTTP, whatever language you use. In Python, `httpx` and `authlib` do the job:

```python
import httpx
from authlib.oauth2.rfc7636 import create_s256_code_challenge

AUTH = "https://auth.claude.com"
```

`httpx` makes the back-end requests. From `authlib` you import `create_s256_code_challenge`, which turns your Proof Key for Code Exchange (PKCE) code verifier, a random value created for each sign-in, into the `S256` code challenge that goes in the authorization URL. The rest of the setup uses standard library modules such as `secrets` and `urllib.parse`.